**Q: Our playbook project is set up in Claude and the connectors are on. I was going to test it on the big new deal that came in this morning. Good idea?**

Start with something you can easily check instead. Pick an NDA you negotiated recently, because you already have your own redline to compare against. In your NDA playbook project, start a chat, attach the counterparty's draft from that negotiation, and ask Claude to review it against the playbook. You can ask for a review doc, where the deal owner reads the recommendation and asks questions in comments. Once you agree with the findings, you can open the draft in Word and ask Claude for Word for the redline.